**`disableBrowserExternalNavigation` managed setting**

`disableBrowserExternalNavigation`, when set to `true`, turns off external browsing entirely in the Browser pane of Claude Desktop's Code tab. It blocks all external navigation, including to sites on the organization's allowlist.

```json
{ "disableBrowserExternalNavigation": true }
```

In the Code tab, localhost dev servers and file previews keep working, but HTML previews in SSH and WSL sessions don't run scripts. The effect is stronger in Desktop's Cowork and chat, where the built-in browser is off for users and Claude, including for localhost pages.